**Q: The Files pane in Claude Desktop's Code tab looks different from what I remember. What changed, and can it show Office documents?**

The Files pane was reworked in Claude Desktop v1.44121.1, released on 2026-09-02. That release changed the pane to open files as tabs next to a file tree that you can collapse. It also brought preview tabs that open with a single click, multi-select, and richer right-click menus.

As for documents, the release added inline previews for PDF, Word, Excel, and PowerPoint files. A project that holds an Excel workbook or a PowerPoint deck alongside its code can have those files previewed inside the Files pane.